Prompt caching is the odd one out among Claude Platform's four approaches to managing tool context. It reduces what a developer pays for repeated tokens on subsequent requests, but every one of those tokens still sits in the context window. The other three change the token count itself. Tool search keeps tool definitions out until Claude asks for them, programmatic tool calling keeps intermediate results out of the conversation history, and context editing removes old `tool_result` blocks, the outputs that tools returned earlier.